**Task budget**

A task budget on Claude Platform is a single allowance of tokens that every request in an agent loop draws from. An agent loop is the repeated cycle of calls a model makes while working through one task. The model watches the allowance count down and can pace its work to it, which makes the budget a signal: a visible count that nothing enforces. Task budgets suit loops that run unattended.